**My understanding is that once our company has zero data retention from Anthropic, every business using our Claude-powered app inherits it. Right?**

No, it isn't automatic. A platform built on Claude has to check which of its own customers, which Anthropic calls "end customers," are eligible before offering them zero data retention (ZDR). Eligibility has two parts, and both must hold. The end customer needs a direct agreement with your company, and it has to meet Anthropic's eligibility criteria. A business that satisfies only one of the two isn't eligible. This check applies to certain models, so run it before you promise ZDR to a customer on any model that it covers.